**I thought an API key's ID was just the `sk-ant-...` string. Is that what I'll see when I update a key with the Claude API?**

The ID and the key string are different values. In Anthropic's example `APIKey` object, returned by Update API Key (`POST /v1/organizations/api_keys/{api_key_id}`), the `id` starts with the prefix `apikey_`. The `sk-ant-` string appears in shortened form, in a field named `partial_key_hint` that shows a beginning and an ending joined by three dots.

The two fields from that example response:

```json
{
  "id": "apikey_01BcDeFgHjKmNpQrStUvWxYz",
  "partial_key_hint": "sk-ant-api03-R2D...igAA"
}
```

The `api_key_id` path parameter expects the key's ID, which is the `apikey_` value here.